Caylent Accelerate, Caylent's Claude-based agentic delivery system, follows a fixed order in database modernization. Before translation begins, the pipeline parses the full inventory, classifies every object by complexity and retires dead code. Claude then translates the active objects into the target dialect and tests them. A guardrail agent validates each translation before it commits, and a summary agent turns the results into a business-ready assessment with time and cost projections.